One agent in the single-agent-loop-kit support-desk example already saw every request and wrote the final reply, and for that reason the 2026-10-08 audit picked it to become the single loop. That agent was the router. Its verdict in the audit's plan, PLAN.md, is "main", marked with high confidence and backed by lines 65-92 of `app/orchestrator.py` and lines 3 and 25 of `router.md`.